Before each fan-out, a real-estate appraisal tool lists its session's threads and refuses to start work when the count nears the cap. Since the lead agent gained an advisor, a model it consults mid-turn, that guard trips too early.

In Claude Managed Agents (beta), each consultation runs as its own thread, and it appears in the session's thread list. Its `parent_thread_id` is the primary thread, so it looks like any other child. Its `agent` field tells it apart, showing the configured model:

```json
{"type": "advisor", "model": "claude-opus-5-6"}
```

Advisor threads are exempt from the 25-child-thread limit. The guard should skip entries whose `agent` has type `advisor` before counting. Consultations take no slot away from the subagents that research comparable properties.